**Pre-enrollment checklist for EFS when linked Google Cloud projects aren't new**

Before enrolling a project in Enterprise Frontier Safeguards (EFS), the beta feature that keeps retained Claude prompts and responses in a platform's own Cloud Storage bucket, work through these checks.

1. **Confirm that storage passed.** After buckets and keys are saved with the data controls API, Anthropic checks each of them, which usually takes around half an hour. Retrieve the settings with the Python SDK until every bucket and key shows `active`. A failed check means fixing what the response names and saving again.

```python
import anthropic

client = anthropic.Anthropic()
print(
    client.beta.organization.providers.google.projects.data_controls.retrieve(
        "123456789012"
    )
)
```

2. **List every linked project.** Google's data retention and data sharing settings must be off for Claude models in each. Otherwise Anthropic can retain that project's requests outside your bucket. New projects can be skipped, since both settings start off.

3. **Check for the Cyber Verification Program.** If you use it, ask your Anthropic account team before changing either setting.

4. **Write out the combinations.** The command below affects a single model, so it runs once per project, model and endpoint where either setting is on. One project with a setting on for two models at two endpoints needs four runs.

5. **Send the request** with that endpoint's `HOST` and `LOCATION`, such as `aiplatform.us.rep.googleapis.com` and `us`:

```bash
curl "https://HOST/v1beta1/projects/PROJECT_ID/locations/LOCATION/publishers/anthropic/models/MODEL:setPublisherModelConfig" \
  -H "Authorization: Bearer $(gcloud auth print-access-token)" \
  -H "content-type: application/json" \
  -d '{
    "publisherModelConfig": {
      "claudeFeatureConfig": {"advancedAiEnabled": false},
      "dataSharingEnabledProvider": "MODEL_PROVIDER_UNSPECIFIED"
    },
    "updateMask": "claudeFeatureConfig.advancedAiEnabled,dataSharingEnabledProvider"
  }'
```